At an engineering firm, platform administrator Henrik wants colleagues to choose one particular model option from Claude Code's model menu. It isn't listed there, so he has been posting reminders in chat about what to use.

An environment variable introduced in Claude Code 2.1.78 (March 17, 2026) fits: `ANTHROPIC_CUSTOM_MODEL_OPTION` adds a custom entry to the `/model` picker. Two optional variables, formed by adding the `_NAME` and `_DESCRIPTION` suffixes, control how that entry is displayed:

- `ANTHROPIC_CUSTOM_MODEL_OPTION` adds the entry.
- `ANTHROPIC_CUSTOM_MODEL_OPTION_NAME` optionally sets its display name.
- `ANTHROPIC_CUSTOM_MODEL_OPTION_DESCRIPTION` optionally sets its display description.

Henrik sets these in his colleagues' environments, and on 2.1.78 or later they can pick the entry by running `/model`.